**Self-check exercises: from tool schema to quote string in a Claude chatbot**

These exercises cover Anthropic's car insurance support example, a Python SDK application in which Claude (`claude-opus-5-6`) requests a client-side tool and the application runs it. The relevant code:

```python
def get_quote(make, model, year, mileage, driver_age):
    """Returns the premium per month in USD"""
    time.sleep(1)
    return 100

def handle_tool_use(self, func_name, func_params):
    if func_name == "get_quote":
        premium = get_quote(**func_params)
        return f"Quote generated: ${premium:.2f} per month"

    raise Exception("An unexpected tool was used")
```

**1. What comes before writing any tool code?**
A list of the external tools or APIs that the prompt should use. This example starts with `get_quote` alone.

**2. Does `{"make": "Nissan", "model": "Leaf", "year": "2022", "mileage": 18000}` fit the tool's `input_schema`?**
No. The schema is an `"object"` in which `make` and `model` are `"string"`, while `year`, `mileage` and `driver_age` are `"integer"`, and all five appear in `required`. This input writes the manufacturing year as a string and omits the primary driver's age.

**3. A teammate renames the function parameter `driver_age` to `age` and leaves the schema alone. What breaks?**
The call `get_quote(**func_params)`. It unpacks Claude's `tool_use.input` by name, so the function's parameters have to match the schema's properties.

**4. Which string does the handler return for a valid request?**
`Quote generated: $100.00 per month`. The function is a stub that pauses for one second and returns 100 for any vehicle. The string is sent to Claude as the `tool_result` content. Real pricing can come from an HTTP endpoint or a database.

**5. What happens if `func_name` is `"lookup_policy"`?**
The handler raises `Exception("An unexpected tool was used")`, as it does for every name except `get_quote`.